**`getAQueueOperatingHours` and `QueueOperatingHoursUpdate`**

`getAQueueOperatingHours` is the Zoom Contact Center API operation that gets a queue's operating hours, and `QueueOperatingHoursUpdate` is the one that updates them. Both address the queue's `operating_hours` path under the base URL `https://api.zoom.us/v2`, the first with GET and the second with PATCH. The update ID starts with a capital letter.

```
GET   /contact_center/queues/{queueId}/operating_hours  getAQueueOperatingHours
PATCH /contact_center/queues/{queueId}/operating_hours  QueueOperatingHoursUpdate
```